# Where the AI Fluency Framework Came From

The AI Fluency Framework is a model for working with AI that is made of four interconnected competencies: Delegation, Description, Discernment, and Diligence. Because each name begins with the same letter, it is also called the 4D framework. Its purpose is human-AI collaboration that is more effective, efficient, ethical, and safe, and it is meant to hold regardless of which new AI models or tools emerge.

Two professors created it. Rick Dakan of Ringling College of Art and Design and Joseph Feller of University College Cork developed the framework in 2023-2024, drawing on their research into how AI tools like Claude were transforming creative and business processes. It has informed undergraduate and postgraduate courses at both institutions, along with staff training initiatives and community outreach events.

Anthropic partnered with Dakan and Feller to build a course on this foundation. The result is "AI Fluency: Framework and foundations," an open online course on Claude Academy that teaches collaboration with AI through the four competencies. Anthropic recognized in the framework a vision that it shared: helping people interact with AI effectively and responsibly, beyond just "cool prompts." The partnership also reflects Anthropic's view that no single discipline or viewpoint can fully address responsible AI development and engagement, so the course combines expertise in AI systems, education, creativity, and business innovation.

The intended audience is broad. The course sets out to make AI Fluency accessible and useful to everyone, whatever stage of AI expertise a learner has reached.